**Before you report a problem with the Rust SDK for Claude**

Bug reports, questions and suggestions about the Anthropic Rust SDK all go to one place: an issue in the GitHub repository at https://github.com/anthropics/anthropic-sdk-rust. Three steps make such an issue easier to act on.

**1. Check whether an upgrade explains the break.** The `anthropic` crate numbers its releases by SemVer as Cargo defines it. The SDK is in beta, so breaking changes are allowed in minor releases before 1.0. Code that stops working after a minor upgrade may have met such a change.

**2. Name both versions.** The crate version is one number. The Claude API version, which every request uses, is another. The SDK release covered here sends `2026-10-21`.

**3. Shrink the problem with the mock client.** Run `cargo add anthropic --features test-util` to turn on the Cargo feature that supplies it. You queue responses on the mock, then inspect the requests that it recorded:

```rust
use anthropic::{
    transport::mock::MockHttpClient,
    types::messages::{Message, MessageCreateParams, MessageParam, Model},
};

#[tokio::main]
async fn main() -> anthropic::Result<()> {
    let api = MockHttpClient::new();
    api.push_message(Message::mock("Queued reply"));

    let params = MessageCreateParams::builder()
        .model(Model::ClaudeOpus5_6)
        .max_tokens(1024)
        .messages([MessageParam::user("Ping")])
        .build();
    let message = api.client().messages().create(params).await?;

    assert_eq!(message.text(), "Queued reply");
    assert_eq!(api.last_request().json()["max_tokens"], 1024);
    Ok(())
}
```

The first assertion checks the reply that your code received, and the second checks what the SDK put in the request body.